**Building and testing a project inside the sandbox (TypeScript Agent SDK)**

To have a TypeScript Agent SDK agent build and test a project in the sandbox, combine three settings: sandboxing on, Bash commands auto-approved, and local binding allowed, which on macOS lets processes listen on ports and connect to localhost. Error handling surrounds the loop, since a sandbox that can't start produces an error result followed by a throw from a single-shot call. All three settings go in the `sandbox` option of `query()`:

```typescript
try {
  for await (const message of query({
    prompt: "Build and test my project",
    options: { sandbox: { enabled: true, autoAllowBashIfSandboxed: true, network: { allowLocalBinding: true } } }
  })) {
    if ("result" in message) console.log(message.result);
  }
} catch (error) {
  console.log(`Session ended with an error: ${error}`);
}
```